**Since the December 2024 announcement was largely about Claude 3.5 Haiku, I assume that's the model being trained in Amazon Bedrock Model Distillation?**

It isn't. As announced on December 3, 2024, the model being trained, called the "student," is Claude 3 Haiku. The "teacher," whose knowledge is transferred to the student, is Claude 3.5 Sonnet. Anthropic said this technique enables customers to run sophisticated tasks such as retrieval augmented generation (RAG) and data analysis at a fraction of the cost. Claude 3.5 Haiku appeared in the same announcement for other reasons: latency-optimized inference on AWS Trainium2 and a price cut.